**I've used Claude Code for a while and like having one configuration everywhere. Any reason not to turn on `sandbox.allowNestedUserNamespaces` across the board, just in case something needs Chromium later?**

There is a reason, and Anthropic's advice is explicit: "Turn it on only where you need it." The setting lets sandboxed commands on Linux create user namespaces, which Chromium and similar tools require to run inside Claude Code's sandbox. Anthropic describes the cost as "a real tradeoff": code from a sandboxed command can end up running outside the sandbox, and none of the sandbox's restrictions should be relied on while the setting is on.

In practice, that means setting it to `true` where you actually test in a browser or run another tool that needs user namespaces, and leaving it off elsewhere.